**Q:** Being cautious here. I want `blocked_domains` on my Claude Managed Agents `web_fetch` tool to include `localhost`, `intranet`, a few IP addresses and all of `co.uk`. There's also a site with accented letters in its name. Any trouble?

**A:** Every one of those returns a 400 `invalid_request_error` as written, because block lists follow the same rules as allow lists. The web tools' domain lists reject IP addresses in any form, single-label names such as `intranet`, and bare TLDs or registry suffixes such as `com` and `co.uk`. They also reject `localhost` and any host ending in `.localhost`, `.local`, `.internal`, `.localdomain` or `.invalid`. The accented name can be fixed: non-ASCII text is refused, so convert it to its `xn--` Punycode form.